**Q: Which tool names in Reply.io MCP for Claude deal with sequences?**

The tools listed for Reply.io MCP for Claude, the plugin connecting a Reply.io account to Claude, include these sequence-related ones:

- Building and enrolling: `reply_add_sequence_steps`, `reply_add_contact_to_sequence`
- Schedules and sending accounts: `reply_assign_schedule_to_sequence`, `reply_assign_email_account_to_sequence`, `reply_assign_email_account_to_sequence_contacts`
- Status and ownership: `reply_archive_sequence`, `reply_change_sequence_owner`, `reply_change_status_in_sequence`
- Reporting: `reply_compare_sequence_performance`

Each of these names begins with the `reply_` prefix. Two of them have similar names and are separate tools: `reply_assign_email_account_to_sequence` and `reply_assign_email_account_to_sequence_contacts`.